**Code review: the result returned by `activate_skill`**

The change adds a dedicated activation tool for Agent Skills, a tool that takes a skill name and returns that skill's content. The first revision returned bare, untagged text and appended the full contents of every file in the skill directory.

**Comment 1: stop reading bundled files up front.** The tool may enumerate scripts, references and assets, but it should not eagerly read them. The model fetches a specific file with its file-read tools once the skill's instructions refer to it. For a large skill directory, consider capping the listing and adding a note that it may be incomplete.

**Comment 2: consider tagging the output.** A shape like this one works:

```xml
<skill_content name="pdf-processing">
[SKILL.md body]

Skill directory: /home/user/.agents/skills/pdf-processing
Relative paths in this skill are relative to the skill directory.

<skill_resources>
  <file>scripts/extract.py</file>
  <file>scripts/merge.py</file>
</skill_resources>
</skill_content>
```

Tags pay off in three ways. The model can tell skill instructions apart from the rest of the conversation. The harness (our agent code around the model) can spot skill content during context compaction, when older messages are truncated or summarized. The `<skill_resources>` block shows the model which files exist without loading any of them, which also addresses Comment 1.

**Comment 3: stripping the frontmatter is fine.** The revision parses out the YAML frontmatter of `SKILL.md` and returns only the markdown instructions, having already extracted `name` and `description` during discovery. Most existing implementations with a dedicated activation tool do the same, so no change is requested here.